Firewall rules, the contents of a container image, key rotation, separation of untrusted workloads, process permissions, stored logs and abandoned memory copies have one thing in common: they become your work once Claude Managed Agents sandboxes (beta) are self-hosted. Multitenant isolation, agent-context minimization, and the integrity of sessions and work queues remain with Anthropic, self-hosted or not, because it runs those parts. This division is the shared responsibility model.